**Inference hooks on Claude Enterprise: fire-and-forget logging, or does my server answer back?**

Your server answers back. Inference hooks use a verdict round trip: the content you chose to check, by default prompts and tool calls, goes to your organization's AI security server, and that server returns a verdict of allow or deny. Each item is held for the verdict before Claude processes it.

The settings decide what a deny does. With **Enforce verdicts** on and **Mode** set to **Allow the request** or **Block the request**, a deny blocks the request. With it on and **Mode** set to **Shadow mode**, your server still receives content and returns verdicts, but a deny blocks nothing. When **Enforce verdicts** is off, no round trip happens, because your server is never contacted.